**Shell cookbook: one `spire-agent` fetch, three uses**

These recipes handle a JWT-SVID, the signed token with which a SPIRE workload proves its SPIFFE ID to the Claude API under Workload Identity Federation.

**Recipe 1: print the claims.**

```bash
spire-agent api fetch jwt \
  -audience https://api.anthropic.com \
  -socketPath /run/spire/sockets/agent.sock \
  -output json \
 | jq -r '.[0].svids[0].svid' \
 | jq -rR 'split(".")[1] | gsub("-";"+") | gsub("_";"/") | @base64d | fromjson'
```

With `-output json`, the SVID response and the bundle response arrive together as a two-element array, so the first `jq` selects `.[0]` to reach the bare token. The second `jq` decodes the payload. Read three claims in the result:

- `iss` equals the OIDC Discovery Provider URL registered with Anthropic.
- `sub` is the workload's SPIFFE ID.
- `aud` includes `https://api.anthropic.com`.

On a SPIFFE implementation other than SPIRE, swap the fetch for that product's CLI or Workload API client and keep the decoding step.

**Recipe 2: extract the token when `-output` is unavailable.** A SPIRE version without the flag writes a labeled block in place of JSON, and `awk` pulls out the token line:

```bash
spire-agent api fetch jwt \
  -audience https://api.anthropic.com \
  -socketPath /run/spire/sockets/agent.sock \
 | awk '/^[[:space:]]*eyJ/{print $1; exit}'
```

**Recipe 3: hand the token to an SDK in a language other than Python or Go.** Write it to disk and name the path, which is the same mechanism that spiffe-helper uses:

```bash
spire-agent api fetch jwt \
  -audience https://api.anthropic.com \
  -socketPath /run/spire/sockets/agent.sock \
  -output json \
 | jq -r '.[0].svids[0].svid' > /var/run/secrets/anthropic.com/token
export ANTHROPIC_IDENTITY_TOKEN_FILE=/var/run/secrets/anthropic.com/token
```

Your runtime's SPIFFE Workload API client can do the fetch instead of the CLI. The other federation environment variables must also be set. The SDK rereads the file on every token exchange, so keep a fresh token in it.